**Omitting `type:` and comparing with symbols in Ruby SDK v2**

A beta Managed Agents model instance can be created without its required one-value type in Claude Ruby SDK v2, the first major version on API version `2026-10-21`, because the keyword defaults to that value:

```ruby
Anthropic::Beta::Sessions::BetaManagedAgentsTextBlock.new(text: "Hello Claude!")
```

Calls to `client.beta.sessions.resources.add` may skip `type:` too. For reading, a symbol stands in for the deleted enum constant, so a check against `BetaManagedAgentsAgentMessageEvent::Type::AGENT_MESSAGE` becomes:

```ruby
event.type == :"agent.message"
```